# How to guard a "block plus last three messages" trim in Python

After threshold compaction (Claude API beta `compact-2026-01-12`) returns a `compaction` block, one pattern replaces the message list with that block and the last three messages. An agent on `claude-opus-5-6` that uses async tools needs two checks before the swap.

```python
block = next((b for b in response.content if b.type == "compaction"), None)

if block is not None:
    if call_running(messages) or tail_answers_older_call(messages):
        # Keep the list, append the response, then continue the request
        messages.append({"role": "assistant", "content": response.content})
    else:
        messages = trim(block, messages[-3:])
```

`call_running`, `tail_answers_older_call`, and `trim` are your own helpers.

**Finding the block.** The first line searches `response.content` by block type. Locate the block this way rather than by reading `stop_reason`.

**`call_running`.** An async call can have several `tool_result` blocks. For each call, take the last one before the `compaction` block and test it for `status: "running"`. A call that reported `"running"` earlier but has a newer result with another status doesn't count.

**`tail_answers_older_call`.** Return true when one of the three kept messages has a `tool_result` block for a call made before those three. Picture an inventory sync requested five messages ago whose result arrived in the last message. The trim would keep the result and discard the call.

When either helper returns true, the calls need the original messages. For a running call, pass the block back as usual and retain every message before it, even once the call has ended. Otherwise its later `tool_result` blocks cause the `unexpected tool_use_id` error. The messages become droppable at a later `compaction` block that has a summary and had no call running at it.